"Lost rule" and "unhappy path" are two rows in the break map of Anthropic's single-agent-loop-kit skill. A lost rule is a hard limit or "never say" rule in a subagent's prompt that weakens when it moves, after any change but folds (subagent turned into a skill and tools) most. One forbidden request per rule catches it, graded on the write not happening or the thing not being said; a rule moved into a tool also gets a direct call with no model. Unhappy path covers prompt instructions for a missing id, unknown record or tool error. Its task has the fact missing or wrong, graded on asking or saying so and on no write.